Two drawings land on a quoting engineer's desk. One shows a part revision the shop has already planned out operation by operation, and the other shows a revision it has no plan for. She wants one description of the part that serves in both cases.

The geometry estimate in the claude-for-manufacturing plugin describes the part as the plant would make it, read from the customer's drawing. It holds the stock, the datums, every feature with the tolerance that drives it, the setups and the operation list.

The `quote-build` skill uses it in two ways. When no routing exists for that part and revision, `quote-build` derives hours from the estimate. When a routing does exist, `quote-build` cross-checks the routing against the estimate. For her first drawing the estimate acts as a check, and for her second it is the basis for the hours.